The canva-creator skill in Anthropic's small-business plugin brackets its HubSpot staging with two calls. It first creates the campaign, using the campaign name and the start and end dates from the posting calendar:

```
POST /marketing/v3/campaigns
```

After the social posts are staged, it confirms the queue:

```
GET /marketing/v3/social/posts?status=SCHEDULED
```

Claude then shows the owner the returned list and a direct link to the HubSpot campaign view.